**Will Claude change or remove my Flipsnack collections without checking with me? I'm a little nervous about connecting an account that holds all our catalogs.**

According to the Flipsnack connector's listing in the Claude marketplace, three actions are marked as destructive, and Claude asks before running them. The first is updating a flipbook collection. The second is replacing a collection's reader permissions, meaning the list of people allowed to read a private collection. The third is deleting a collection. If you ask Claude to retitle a catalog, swap its reader list or remove it, the listing says you will be asked before the action runs.